**Q: We have a data-export tool that runs for minutes, and our chat with the Claude agent is frozen until it returns. Do we need a second session just to keep talking?**

No. Claude Managed Agents (beta, header `managed-agents-2026-04-01`) has async tools for this case. A custom tool is one that your own client executes when the agent calls it. With async tools, the client runs that slow tool in the background and keeps sending messages to the agent in the same session while the work continues. When the tool finishes, the client sends its result.

A release agent makes a good picture. You ask it to deploy, then remember the release note is due. You ask for the draft while the deploy is still in progress, and one session gives you both, without waiting for the deploy to end.